Choosing how finely to slice Claude API usage depends on the report being built. A summary of the week or month works with one-day intervals. Daily patterns show up in one-hour intervals, and minute-level analysis needs one-minute intervals. In the legacy Usage and Cost API for Claude Console organizations, those fixed intervals are called time buckets, written `1d`, `1h` and `1m`, and a request to `/v1/organizations/usage_report/messages` picks one through the `bucket_width` query parameter.